**I want a list of machines that loaded our console's `PreToolUse` hook. I assume `hook_source = policySettings` means it came from the Enterprise Admin Console?**

Not necessarily. Claude Code sends one `claude_code.hook_registered` event for each hook, with the attributes `hook_source`, `hook_event` and `hook_type`. To build your list, filter your OpenTelemetry collector's events to those where `hook_source` is `policySettings` and `hook_event` is `PreToolUse`, then collect the `host.name` values.

The catch is that a hook from the computer's own Claude Code managed settings also shows `policySettings`. The event gives only the hook's event and type and never names its program. On a computer whose managed settings define a hook for the same event, the record can't tell you which of the two was loaded.